Two terminal tabs are open side by side while a developer tests a subtitle-timing helper for a language school. She typed her Claude API key into the left tab only, and the script in the right tab can't see it.

What she ran on the left was this:

```bash
export ANTHROPIC_API_KEY="sk-ant-..."
```

That line sets an environment variable for the current shell session and no other. The right tab is a separate session, so she has to run the same `export` there, with her real key in place of the placeholder.

Once `ANTHROPIC_API_KEY` is set in a session, her code needs no step to load it: the Claude SDK and the `ant` CLI both read that variable automatically. Setting the key for every new shell, or setting it on Windows, is covered separately under the API key part of the CLI's authentication options.